Kenji writes software for a property management company. His new function pulls a building's maintenance tickets for the tenant-facing agent, and he is tempted to boil them down to a tidy sentence such as "a few open issues" before handing them over.

The "Returns" field of the tool spec template in Anthropic's single-agent-loop-kit points the other way. The line in `skill/templates/tool_spec.md` reads:

```
**Returns:** the raw data the agent needs, not a summary.
```

Two parts of that line shape Kenji's spec. The output is raw data, so the tool passes along the ticket records themselves and not a condensed account of them. The output is also the data that the agent needs, so he writes down which parts of a ticket the agent requires for the tenant's request. He settles this in the spec before writing the tool's code.